For its AWS Signature Version 4 (SigV4) test data, the Anthropic Sandbox Runtime project draws on the official test suite, `aws-sig-v4-test-suite`. It took that suite from the boto/botocore repository, where a copy ships in `tests/unit/auth/aws4_testsuite`, and brought in only part of it. The borrowed material is under the Apache License 2.0. Inside anthropics/sandbox-runtime, the repository of the `srt` sandboxing tool, this vendored subset is stored in the directory `test/fixtures/aws-sigv4-suite`.